At a car insurance company, a developer has set one blanket goal of "90 percent correct" for a support chatbot built on the Claude API. The bot recites products and business hours, and it also produces quotes.

Two of those jobs call for a stricter bar in Anthropic's benchmarks for a Claude customer support agent. Response accuracy is the correctness of general company and product information, judged against what Claude was given in its context, and the target for this introductory information is 100 percent. Content generation effectiveness measures whether Claude recognizes when to generate informational content and how relevant that content is. For the insurer, this means checking both that Claude identifies the moment for a quote and that the quote is accurate. Its target is also 100 percent, because a quote is vital information for a successful customer interaction.